A rollout runbook at a car dealership chat product has one line for failures: "retry later." The team is connecting dealer groups' own buckets to the Claude Platform workspaces those groups already use, and two dealers keep getting stuck.

Enterprise Frontier Safeguards (EFS) has two cases where the answer is a new linked workspace (a workspace tied to one customer's user profile) instead of the existing one:

| Case | What to do |
|---|---|
| The workspace is on Legacy zero data retention (Legacy ZDR), where EFS can't be turned on | Create a new linked workspace for the dealer and move its traffic to it |
| The Admin API request that attaches the bucket returns `baa_confirmation_required` | Create a new linked workspace in the Claude Console |

The first case can be spotted before any request is sent. The second appears only in the response, so the runbook needs a branch for it.